Some teams in an agency may need Claude Desktop to connect differently from the rest of the Claude for Government fleet, and they can't change it themselves because a managed device's configuration window is read-only. Taking the configuration profile off a device hands control back to the local machine, where an administrator can type the bootstrap address into that window through the single-machine setup; a device set up that way still lets the user sign in to claude.ai. To keep the devices managed instead, scope a separate profile to them in the management system.